**How to scaffold and run an MCP App with Claude Code**

This procedure creates an MCP App, an interactive UI application for the Model Context Protocol, by having Claude Code generate the project. Node.js 20 or higher is required before you start.

**1. Install the MCP Apps skill.** Claude Code can install the skill directly. Enter these two commands, in this order:

```
/plugin marketplace add modelcontextprotocol/ext-apps
/plugin install mcp-apps@modelcontextprotocol-ext-apps
```

**2. Confirm the installation.** Ask Claude Code, "What skills do you have access to?" The name to look for in the answer is `create-mcp-app`.

**3. Describe the app.** An ordinary request is enough, for example:

```
Create an MCP App that displays a color picker
```

The request does not mention the skill by name. The agent recognizes that `create-mcp-app` is relevant, loads its instructions, and scaffolds a complete project that includes the server, the UI, and the configuration files.

**4. Install, build and serve.** You may need to change into the app folder first, so check your working directory. On macOS or Linux, run:

```bash
npm install && npm run build && npm run serve
```

Windows PowerShell uses the same three commands with semicolons between them:

```powershell
npm install; npm run build; npm run serve
```

The sequence on both platforms is dependency installation, then the `build` script, then the `serve` script.